A home-made watchdog at a catering company flags any agent job that looks stuck. It kept raising alarms while the agent's seasonal menu plan was being checked, and the owner also wanted to read the checker's thoughts live.

Claude Managed Agents (beta) covers the first need but not the second. When a session has an outcome (a task and rubric sent as `user.define_outcome`), a separate grader scores each iteration. While it runs, the event stream carries `span.outcome_evaluation_ongoing`, a heartbeat containing `outcome_id`. The watchdog can count it as a sign of life. In Python, with the event's JSON as a dictionary:

```python
import time

def note_heartbeat(event, last_seen):
    if event["type"] == "span.outcome_evaluation_ongoing":
        last_seen[event["outcome_id"]] = time.time()
```

The grader's reasoning is opaque: the client sees that it is working, not what it is thinking. The readable text is the `explanation` in `span.outcome_evaluation_end`, once scoring finishes.